Staying on a Claude 4-series model doesn't rule out shorter follow-up requests, provided the model is on this list: `claude-haiku-4-5-20251001`, `claude-sonnet-4-6`, `claude-opus-4-5-20251101`, `claude-opus-4-6`, `claude-opus-4-7` or `claude-opus-4-8`. With any of these, the Messages API can hold the conversation briefly and accept just the new messages plus the previous response `id`. The beta feature providing this is message threads.